**Q: When the legal-clinic intake skill hands me a command for logging a deadline, it sorts the deadline into a category. Which categories are available?**

The category is the `type` field of the `/legal-clinic:deadlines --add` block that the `/legal-clinic:client-intake` skill produces. Both commands belong to the legal-clinic plugin in Anthropic's claude-for-legal repository. The field takes one of eight values: `response`, `hearing`, `statute-of-limitations`, `discovery`, `cure-period`, `filing-window`, `notice`, or `other`. In the block's template, the line looks like this:

```
  type=[response|hearing|statute-of-limitations|discovery|cure-period|filing-window|notice|other]
```

Like the block's other fields, `type` is pre-populated from what the intake surfaced, so the student copies the block with a value already chosen.